Comic-book captions at a small press are produced by one script on the Claude API. A distributor wants the tool rebuilt on Google Cloud, another on Microsoft Foundry, and the developer dreads keeping a different model table for each when handling declined panels.

Client-side fallback, the beta SDK middleware that retries a refused Messages API request on the next listed model, has one list across four platforms: the Claude API, Claude Models on Google Cloud (Anthropic managed), Claude Models on Google Cloud (Google managed), and Microsoft Foundry (hosted on Anthropic). The twelve models are:

- Claude Fable 5.2, Fable 5.1, Fable 5
- Claude Mythos 5.2, Mythos 5.1, Mythos 5
- Claude Opus 5.6, Opus 5.5, Opus 5
- Claude Sonnet 5.6, Sonnet 5.5
- Claude Haiku 5.5

The Foundry deployment must be the one hosted on Anthropic, as Microsoft Foundry (hosted on Azure) has a shorter list.